Message Batches API rate limits come in two forms. One is based on HTTP requests made to the API, and the other restricts how many requests can be waiting to be processed. These limits sit apart from those of the Messages API: using the Batches API has no effect on Messages API rate limits.